Trail descriptions for a hiking-route app are written by Claude through Amazon Bedrock's `bedrock-mantle` endpoint. A teammate pastes `global.anthropic.claude-opus-5-6` into the team chat and suggests dropping it into the existing client.

That ID for Claude Opus 5.6 belongs to a different Bedrock endpoint, `bedrock-runtime`, home of the `InvokeModel` and `Converse` APIs. Its `global` prefix also lets AWS route requests worldwide.

The order of work for the hiking app is:

1. Look at the supported models for `bedrock-mantle`.
2. If Claude Opus 5.6 is absent from that list, plan to call `bedrock-runtime` instead.
3. Before changing endpoints, list the features the app relies on, token counting for example, and check that each is supported.

Only after those checks does the pasted ID go into the code, and then in calls to `bedrock-runtime`.